**Q: Can't I just set my MCP webhook subscriptions to never expire and keep holding them in memory?**

No. In the MCP Events Extension, a webhook subscription lives under a TTL that the client refreshes. The SDK guidance in SEP-3415 (created 2026-10-05) states that a server configured to grant long or no-expiry TTLs MUST persist subscriptions for the lifetime it grants. It also says that SDKs SHOULD refuse a no-expiry cap unless the server author has wired up durable storage.

In-memory state is sufficient only when granted TTLs are short. In that setup, a restart drops all webhook subscriptions and clients resubscribe on their next refresh cycle. To stay in memory, keep the cap short, as in the Python example `MCPServer(webhook_ttl=timedelta(minutes=30))`.